# Worked example: moving a body-authenticated API into a Managed Agents vault

A team has a Claude Managed Agents session that calls a service with a two-step login. An OAuth client-credentials grant yields a token, and later calls send that token in a JSON body field. They want to use a vault `environment_variable` credential, which shows the sandbox an opaque placeholder and inserts the real value at egress. Their environment is Anthropic-hosted, as self-hosted sandboxes do not support this type.

**Choosing what to store.** Vaulting the client secret and letting the agent run the grant would defeat the purpose. Substitution is outbound only, so the issued token would come back into the sandbox unredacted. The team runs the grant in their own backend and vaults the resulting token.

**First attempt.** A developer adds the token in the Console and accepts the defaults. The service answers with its own authentication error. Console-created credentials start header-only, unlike API-created ones that omit `injection_location`, the setting for which request parts receive the secret. The JSON field therefore carried the literal placeholder.

**The fix.** Ticking body injection in the Console form would do it. The developer instead sends a `POST` to update the credential:

```json
{"injection_location": {"body": true}}
```

Because updates merge each field separately, `header` remains `true`, and the resolved setting is:

```json
{ "header": true, "body": true }
```

The session that is still running applies the new setting on its next operation, and the token is then substituted into the body. If body substitution later becomes unnecessary, an update of `{"body": false}` switches it off again without touching `header`.